**The "No silent supplement" rule**

"No silent supplement" is a rule in the `vendor-agreement-review` skill of Anthropic's claude-for-legal repository. It applies when a query to the configured legal research tool returns few or no results for a rule the memo needs, such as the enforceability of a limitation clause, indemnity scope, or governing-law choice. Claude is to report what was found and stop. It must not fill the gap from web search or model knowledge without asking, because a lawyer decides whether to accept lower-confidence sources.